The `list()` method on `client.organization.rate_limits` is the Anthropic Python SDK call for an organization's limits in the Rate Limits API. Looping over its result fetches further pages automatically. Every entry offers `entry.group.type`, `entry.models` and `entry.limits`, and each limit has `limit.type` and `limit.value`. Because `entry.models` may be empty, check it before joining. The call needs Admin API credentials.

```python
client = anthropic.Anthropic()

rate_limits = client.organization.rate_limits.list()

for entry in rate_limits:
    models = f" ({', '.join(entry.models)})" if entry.models else ""
    print(f"{entry.group.type}{models}")
    for limit in entry.limits:
        print(f"  {limit.type}: {limit.value}")
```